Three factors help when selecting an embeddings provider for a Claude Platform application. Dataset size and domain specificity describe how large the model's training data is and how relevant it is to your domain; larger or more domain-specific data generally gives better in-domain embeddings. Inference performance covers embedding lookup speed and end-to-end latency, which matter especially in large-scale production deployments. Customization means options for continued training on private data or for specializing a model to a very specific domain, which can improve performance on unique vocabularies.